Uploads can pass with an allow verdict even though no rule examined them. In Inference hooks, a Claude Enterprise feature, this happens when the AI security server, your service that returns allow or deny verdicts, allows any frame type it doesn't know and has no rules yet for files. Order the rollout accordingly: the server update that handles the file frame ships first, and the Owner's switch comes second. That switch is named **Check files**.